MagicSchool is an AI copilot for K-12 educators and students. It uses Claude, through the Claude Platform, for three main kinds of work: streamlining lesson planning, providing personalized feedback to students, and creating engaging content for students. Anthropic's customer case study on MagicSchool classifies it as a small company in the education industry, located in North America.